Rule 5 closes the list of decision rules in a measured latency search on a Claude API workload and says how a tie is settled. Configurations (combinations of model, effort and thinking) are tied when rule 4's test for a difference in seconds cannot separate them. The choice among them goes to higher quality first. Lower cost comes second, and fewer changes from the baseline comes third.